The claude.ai test page for sign-up from your connector (Signing in with Claude beta) has an expected result for each run:

- **Connect**, then **Continue with Claude**: the same pages as on your test server.
- Log out of your product, **Test again**, then **Continue with Claude**: the same account as before.
- Log out again, **Test again**, then **Use a different login**: your login page, where your Claude sign-in button leads to that same account.

Finish by removing the connector from Claude, deleting the account that the test created in your product, and logging out.